**Registering an external identity provider for workload authentication**

An external identity provider becomes something that federation rules can trust for workload authentication when it is registered, and that registration happens by creating an OIDC federation issuer. Anthropic's Compliance API activity feed logs the step as `platform_federation_issuer_created`. Updates to an issuer are logged as `platform_federation_issuer_updated`, and archiving one is logged as `platform_federation_issuer_archived`.

```
GET /v1/compliance/activities?activity_types[]=platform_federation_issuer_created
```